**Java vs. the other SDKs: same reload window for OAuth credentials?**

*Porting a sandboxed agent to Java. It reads a Linked billing customer's token from a credentials file that we keep updated.*

The window is shorter in Java. The Anthropic SDK reads the sandbox's credentials file again in the last 2 minutes before the token's `expires_at`, while the Java SDK does so in the last 30 seconds. `expires_at` is the expiry field stored in that JSON file next to `access_token`.

A related rule applies whichever language you use: any token written to the file must have more than 30 seconds left before its `expires_at`. Linked billing is part of Claude Platform OAuth, which is in beta, so this behavior can change.